A technical writer shares a repository with API developers. Their input-validation instruction for Claude Code has nothing to do with her documentation work, and she'd like it to appear only when API code is involved.

The fix is a path-scoped rule. A Claude Code rule is a markdown file in `.claude/rules/`, and adding a `paths:` field to its frontmatter controls when it loads. Anthropic's June 18, 2026 article gives this example:

```
---
paths:
  - "src/api/**"
  - "**/*.handler.ts"
---
All API handlers must validate input with Zod before processing.
```

The rule loads only when Claude reads files matching those patterns. A rule scoped to `src/api/**` stays out of context during a docs-only session, so the writer's sessions no longer spend tokens on it. Without `paths:`, the rule would load at every session start.